Imagine that one Slack channel stores `enabled` as `false` and another stores the guest policy `restrict`, which keeps Claude from answering while a Slack guest is there. The repository's configuration declares neither value. After the next run, Claude can be on in the first channel and can answer in the second with a guest present. The cause is the step of a Claude Tag version-control sync that clears undeclared settings through the Claude Tag API (beta, Claude Enterprise only). Both kinds of change deserve a check ahead of the sync.